Who watches the expiry date? The question comes up in a handover meeting at a solar-panel installer, where Claude reads job data from a server on the company's own VM. The departing engineer had assumed that renewal happened somewhere else.

In a Docker Compose deployment of MCP tunnels for Claude Platform (research preview), that duty falls on the operator: whoever runs the stack monitors the server certificate's expiry and renews it before the date passes. This is the certificate that the tunnel's proxy loads from `tls.cert_file`. The manual install signs it with `-days 90`.

How to renew depends on the provisioning flow. With programmatic access, run this from `mcp-tunnel/`:

```bash
docker compose run --rm setup renew-cert --output=dir:/data
```

Without programmatic access, sign a new server certificate with the existing CA and replace `data/tls.crt`. In both flows the proxy reloads the file automatically, with no restart.